**Checking whether the right customers' problems are being solved**

Patterns in feedback can differ from one customer group to another, and a team may want to focus on high-value users or on needs unique to one group. Once the Claude app has finished a first analysis, the conversation can continue with a prompt like this: "Take the top three pain points and show me how they differ between enterprise and SMB customers. Are we solving the right problems for our highest-value segment?" SMB means small and midsize business. Claude answers by comparing segments.